**Is there an API call that lists Cowork sessions running in the cloud? I only know about chats.**

Yes. The Compliance API has a List remote sessions endpoint:

```
GET /v1/compliance/apps/sessions/remote
```

A remote session is a Cowork session that runs in an Anthropic-managed cloud environment. The endpoint lists these sessions across the organizations that your key is allowed to read, so one call can cover more than one organization. It takes two headers: `anthropic-version`, and `x-api-key`, which is optional. The response has a `data` array with one object per session, and each object holds metadata about that session.